**Reading from a file versus pasting in Claude Code**

Writing content to a file and asking Claude to read it is the better route in Claude Code for very large inputs, such as entire files or long logs. It has two benefits over pasting: the conversation transcript stays readable, and Claude can refer back to the file by its path in later turns. The VS Code integrated terminal adds a third reason, because it can drop characters from very large pastes before they reach Claude Code.